An import line at the top of a museum's archive tool breaks right after its dependency bump. The tool passes digitized exhibition catalogues to Claude as PDFs, and it annotates the request blocks with a type that it imports from the `anthropic` Python SDK:

```python
from anthropic.types.beta import BetaBase64PDFBlockParam
```

Version 1.x of the SDK removed that name. Its replacement, in the same beta types module, is `anthropic.types.beta.BetaRequestDocumentBlockParam`:

```python
from anthropic.types.beta import BetaRequestDocumentBlockParam
```

This is a pure rename: the two types are identical, so the blocks that the archive tool builds keep their contents. The edit has to cover the import and every other reference to the old name, such as annotations on helper functions. Once 1.x is installed, running `pyright` or `mypy` is a good cross-check, since a type checker flags nearly all of the edits that this upgrade requires.